**So this is a small annoyance, but nearly all our conversations start with a tool search for the same file lookup tool. Can Claude just have that one ready from the start?**

Yes: remove `defer_loading` from that tool's definition. When you use the Claude API's tool search tool on Claude 4.5 and later models, a tool without `defer_loading` is loaded into context immediately, and Claude can call it with no search first. Only tools marked `defer_loading: true` wait to be discovered.

The recommended split is to leave your 3–5 most frequently used tools non-deferred and defer the rest of the catalog. Your file lookup tool belongs in that small always-loaded group. The tool search tool's own entry also stays non-deferred.